In Managed Agents, a Claude Platform API where prompt caching is in beta, caching needs no opt-in because it is always on. This differs from the Messages API, where a request enables caching with `cache_control`. Cache entries in Managed Agents have a 5-minute lifetime by default. Both cache reads (reusing a stored prompt prefix) and cache writes (storing a new one) are reported in the session's usage. The beta covers all models on the Claude API, Claude Platform on AWS, and Claude Models on Google Cloud (Anthropic managed).